Over two years of evening classes, a paralegal named Dolores has settled on her own way of laying out course notes: nested headings, rules first, cases beneath. She dreads having to explain all those conventions in words to a new study tool.

She doesn't have to. The cold-start-interview skill of the law-student plugin, part of Anthropic's claude-for-legal repository, follows an approach it calls "templates-first." The script it gives Claude says: "if you upload an existing outline, I read it and match your format rather than asking you to describe it."

In practice, Dolores runs `/law-student:cold-start-interview` and, when the interview asks for materials, supplies one of her outlines by pasting its contents or sharing a file path. The skill has Claude take the format from that document. The outline also counts toward the interview's target of ten to twenty study documents.